# Getting a worktree in a self-hosted Claude Code session that started without the repository

In a self-hosted environment, a Claude Code session that didn't start with a given repository can fail to create or enter a worktree for it. You can still get one by having Claude run `git worktree add` and `cd` into the result. If no worktree is needed, Claude can simply `cd` to the repository. The error for this situation reads:

```
No worktree was made or entered, because this session didn't start with the repository at <path>
```